Cost basis preferences and document preferences are the subjects of two tool names, `schwab-as-list-costbasis-preferences` and `schwab-as-list-document-preferences`. Standing authorizations appear in `schwab-as-list-standing-authorizations`, and `schwab-as-list-preferences-and-authorizations` names both topics at once. These four tools come with the Schwab Advisor Services connector, which lets advisors who custody with Schwab Advisor Services read Schwab Advisor Center® information from Claude.